# Code review: a hard-coded token estimate for browser use

The change under review is a Python helper that estimates tool overhead for an agent on Claude Sonnet 5. The agent declares the browser use toolset (`browser_toolset_20260801`, which lets Claude operate a browser the application runs) with all four optional members enabled. It also declares the bash tool and the text editor tool.

```python
TOOL_OVERHEAD_TOKENS = 6610

def estimated_input_tokens(message_tokens):
    return message_tokens + TOOL_OVERHEAD_TOKENS
```

**Comment 1: wrong figure for this model.** The default members cost roughly 6,600 input tokens, which pays for the member tool definitions and the tool use system prompt under standard tool use pricing. About 6,610 is right for the other supported models. Claude Sonnet 5 comes to about 6,670.

**Comment 2: the optional members are not counted.** Enabling all four adds about 880 tokens, which brings the browser portion to about 7,550 on Claude Sonnet 5. The constant would also go out of date if someone later disables members with `configs`, because that lowers the count.

**Comment 3: the name promises more than the value holds.** `TOOL_OVERHEAD_TOKENS` suggests all tools, yet it covers browser use only. The bash tool and text editor tool each carry their own token costs. The computer use tool and any tools we define ourselves would too.

**Suggested change.** Remove the constant. Call the token counting endpoint when an estimate is needed ahead of a request, and record the response `usage` afterward, since it reports the exact count for that request.